**Worked Example: A Session with Pushwoosh ManyMoney**

Consider a hypothetical marketer who has connected an AI client to a Pushwoosh project through Pushwoosh ManyMoney, a Claude marketplace plugin, and who wants to prepare a follow-up to an earlier campaign.

**Step 1: Review results.** The marketer asks in plain language how the earlier campaign performed and why one of its messages failed. The plugin's listing says that it can diagnose message failures and produce revenue and campaign analytics, with no SQL to write and no need to leave the chat. A tool named `check_device` is among those it lists.

**Step 2: Reuse existing material.** Instead of starting from nothing, the marketer asks for copies of earlier assets. The cloning tools include `clone_push_preset` and `clone_line_preset` for presets, `clone_email_template` for email templates, `clone_rich_media` for rich media, `clone_filter` for filters and `clone_journeys` for journeys.

**Step 3: Build what is missing.** From the same AI client, the marketer creates a new audience segment and an event, then drafts an in-app preset. Push, email and SMS presets can be drafted as well. The marketer then adjusts the copied Customer Journey, which the plugin supports along with building a new one. For filters, the plugin offers `compile_filter` in addition to the clone tool.

**Step 4: Tidy up.** The marketer asks to archive the old journey. Two archiving tools are listed, `archive_journey` and `archive_journey_v2`, and `cancel_message` is the listed tool for cancelling a message.